**Finding one Slack user's Claude Tag cost**

Looking up what a particular person spent through Claude in Slack (Claude Tag) calls for that person's Slack user ID, a value like `U0123ABCDEF`. A claude.ai user ID is the wrong identifier here. The result leaves out everything that happened outside Claude Tag, along with any Claude Tag activity that isn't tied to one user. The Slack IDs go in `claude_tag_user_ids[]`, a filter on the Claude API's beta Get Cost By Dimension endpoint, `GET /v1/organizations/analytics/cost`.